**Claude in Microsoft Foundry, hosted on Azure: how responsibilities are divided**

When Anthropic announced that Claude models were generally available in Microsoft Foundry, the offering it launched was hosted on Azure. The arrangement splits the work between the customer's existing Azure setup and Anthropic.

On the customer's side, Claude runs in the organization's Azure environment. The service is Azure-native, so it works with the identity, networking and governance controls already in place, and teams keep the authentication and billing they were using before.

On Anthropic's side sit two roles. Anthropic operates the inference, meaning the computation in which a model produces its responses, and Anthropic is the data processor. Hosting on Azure therefore does not change which company operates the models.

Location is a separate question from operator, and the customer decides it. Customers can choose where inference is processed, and one of the choices is a US data zone, intended for teams with data residency requirements, that is, rules about where their data must be handled.

At general availability, two models were offered to start: Claude Opus 4.8 and Claude Haiku 4.5. Both were available in the Messages API, with core capabilities that included prompt caching and extended thinking. Anthropic named coding, agentic work and complex reasoning as the range of use cases these capabilities support, and it said it would keep expanding what Foundry offers over time.